The effort level has to be settled before a conversation starts when thinking is turned off on certain Claude models, because on those models it can't be raised or lowered midway. The same models also cap the level: turning off thinking through `thinking.type` on the Messages API works only when effort is `high` or below. Claude Sonnet 5.5 with `"between_tools"` has that cap, as do Claude Haiku 5.5 and Claude Opus 5 with `"disabled"`. Together these two rules are the effort limit on turning off thinking.